**Would `Anthropic: pilot` work as a Claude project tag value? The capital A should get around the reserved prefix.**

No. The ban on values starting with `anthropic:` ignores case, so `Anthropic: pilot` breaks the rule. In the Admin API's project tags beta, a value must satisfy all of the following:

- It is 1–256 characters long.
- It has no whitespace at the start or the end.
- It doesn't begin with `anthropic:` in any letter case.
- It holds no tabs, line breaks or other control characters.
- It holds no invisible characters, such as zero-width spaces or the joiners inside combined emoji.

Spaces and commas within the text are allowed, which makes `Pilot, phase one` a valid choice.